The Daily Legal Brief is the output template that the `/brief` skill in Anthropic's legal plugin (anthropics/knowledge-work-plugins) uses for `/brief daily`. It has seven headings:

```
### Urgent / Action Required
### Contract Pipeline
### New Requests
### Calendar Today
### Team Activity
### This Week's Deadlines
### Sources Not Available
```

Urgent items are sorted by urgency. Contract Pipeline splits into Awaiting Your Review, Pending Counterparty Response and Approaching Deadlines. New Requests covers what arrived since the last brief, and the final heading lists sources that were not connected or returned errors.